A brand strategist wants something to test his thinking against before client meetings, and his colleague on the editorial side struggles to keep one voice across many channels. TRY, the Norwegian advertising and marketing group, uses Claude Enterprise for both kinds of work, according to Anthropic's case study. In creative strategy and development, TRY uses Claude as a "strategic AI sparring partner" for client strategy development. It also applies Claude to creative brief enhancement, concept testing and refinement, and market and competitive analysis. In content development, TRY's uses are content strategy development, multi-channel content adaptation, media analysis and trend identification, and tone of voice generation and consistency. The strategist's need matches the first group of uses, and his colleague's matches the second.